Nadia writes a weekly column on personal finance, and readers have started asking her about digital currencies. She already works in Claude and wonders whether current market information can be brought into it.

The Claude marketplace lists CoinMarketCap as a plugin that can be added to Claude, and the listing page has an "Add to Claude" button for doing so. Its tagline reads "Real-time crypto market and on-chain data analysis." According to the listing, CoinMarketCap MCP, the name it uses for the offering, provides professional tools for comprehensive cryptocurrency market analysis. That description is the listing's own claim. For Nadia, the tagline names the two kinds of material on offer: real-time crypto market data and on-chain data.